**Support matrix for event deltas**

*Filling in a spreadsheet of platforms and models. Where do incremental previews for Claude Managed Agents work, and are any cells different?*

Every cell reads the same: beta. Event deltas, which let a client render an agent's response text while the model is still generating it, are offered through the Managed Agents API in beta for all models that it supports. The four platforms share that status:

- Claude API
- Amazon Bedrock
- Claude Platform on AWS
- Claude Models on Google Cloud (Anthropic managed)

Choosing another model or another of these platforms doesn't move the feature out of beta. Add a note to your sheet that the beta header `managed-agents-2026-04-01` is required.